# How to update an organization's automation scripts for Anthropic C# SDK 13.25.0

These steps suit C# code that deletes resources, monitors telemetry destinations, works with Claude Tag Bundles and pulls reports, and that was last built before 13.21.0.

1. **Switch to resource-named IDs.** A resource-named ID says what it identifies, as `skill_id` and `message_batch_id` do. Version 13.21.0 (2026-12-14) added such fields to delete responses and deprecated the plain `id`. The change reached Claude Tag delete responses in 13.23.0 (2026-12-18) and more delete responses in 13.24.0 (2026-12-21). In webhook handlers, prefer names like `session_id` to `data.id`, which 13.21.0 deprecated.

2. **Fix the telemetry health path.** Telemetry destinations became available outside beta in 13.22.0 (2026-12-16). The beta resource then matched the generally available fields and sent no beta value by default. Move reads of `last_error`, `last_error_at` and `last_success_at` from `delivery_health` down to `delivery_health.traces`. After a delete, read `telemetry_destination_id`, which replaced `id` in that response.

3. **Use the newer Bundle operations.** Creating a Claude Tag Bundle, renaming one, and handling its credentials and domains were all added in 13.25.0 (2026-12-22). Read-only repositories for Bundles date from 13.21.0.

4. **Extend the reports.** The product filter of the usage and cost reports gained Claude Meetings in 13.21.0 and Claude Science in 13.23.0, and those reports received chat and session tags in 13.21.0. On the analytics side, pick up plugin IDs in organization plugin analytics (13.22.0), connector file upload and download counts (13.23.0), and the tagged request count for each user (13.23.0).